Counting heads by hand has become tedious for the systems developer at a chain of climbing gyms. Leadership asks each month how many staff use Claude Enterprise, how many invitations are still unanswered, and whether anyone touches the skills and connectors that were set up for them.

The Claude Enterprise Analytics API answers both kinds of question without adding up individual records. Its activity summaries report organization-level daily, weekly, and monthly active users, along with seat counts and pending invites. Comparing active users with seats shows how much of the rollout is in use. Its adoption breakdowns cover classic projects, the new projects experience, skills, and connectors, which shows what staff have picked up.

Both sets are engagement and adoption data, available on all Enterprise plans. The developer calls them with an Analytics API key that has the `read:analytics` scope.